**How to set timeouts and retries for an unattended TypeScript Agent SDK job**

A nightly job has nobody to restart it, so its request timeout and retry behavior are worth setting deliberately. In the TypeScript Agent SDK these controls are environment variables read by the Claude Code CLI subprocess.

1. Pass the variables through the `env` option of `query()`. Spread `process.env` first and write each value as a string.

2. Choose the header wait. `API_TIMEOUT_MS` is the number of milliseconds one request attempt can wait for response headers, `600000` by default, and it applies to subagents as well as the main loop. It does not cap a response that is already streaming.

3. Choose the retry count. `CLAUDE_CODE_MAX_RETRIES` defaults to `10` and is capped at `15`. Every retry receives a fresh `API_TIMEOUT_MS` window, so the two values together determine how long attempts can sit waiting for headers.

4. For longer outages, add `CLAUDE_CODE_RETRY_WATCHDOG=1`, which makes Claude Code keep retrying transient capacity errors. When this variable is set on Claude Code v2.1.199 or later, the cap of `15` no longer applies, and the default retry count for other transient errors becomes `300`.

```typescript
import { query } from "@anthropic-ai/claude-agent-sdk";

for await (const message of query({
  prompt: "Analyze this code",
  options: {
    env: {
      ...process.env,
      API_TIMEOUT_MS: "120000",
      CLAUDE_CODE_RETRY_WATCHDOG: "1",
    },
  },
})) {
  console.log(message);
}
```

This job gives each attempt two minutes to receive headers. It leaves `CLAUDE_CODE_MAX_RETRIES` unset, so on v2.1.199 or later the default of `300` covers transient errors other than capacity errors. The SDK's patch number tracks the bundled Claude Code version, so SDK v0.3.199 or later supplies that behavior.